**Q: I assumed the Claude SDK adapts my parameters to suit each fallback model. Doesn't it?**

No. When the client-side fallback middleware (beta) retries a refused request on a model from your list, it sends the settings from your original request. The fallback model might not accept one of them, and then the retry fails with a 400 error even though the first model took the same request.

One frequent trigger is fast mode:

```
speed: "fast"
```

Look at which field the error names. On the fallback model's entry, give that field a different value, or `null` to remove it. Note that in a stream the TypeScript, C#, Java and Ruby SDKs apply only `model` and `speed` from an entry.